"Can I flip a switch halfway through a chat, once the customer asks for a slow fleet search?" asks a Java developer at a car rental company. He wants the agent to keep answering while that search runs.

The behavior he wants is async tools in Claude Managed Agents (beta, header `managed-agents-2026-04-01`), but the choice has to be made at the start. Async tools are turned on when the session is created, and the setting can't be changed afterward. The value is:

```json
{"type": "enabled"}
```

The field is `async_tools`, spelled `asyncTools` in Java and PHP and `AsyncTools` in C# and Go. He sets `asyncTools` on any session that might need it. That one setting covers the primary thread, subagents and the threads of workflow runs. It can add runtime and token costs.